**How to get the StockPilot workshop running**

StockPilot (Code with Claude 2026, Workshop W5) lives in `agent-decomposition` within `anthropics/cwc-workshops`. The materials are not maintained and do not accept contributions. Its `.claude/CLAUDE.md` sets up Claude Code as a pairing partner for someone learning the tool → skill → subagent decision framework on an inventory agent, making requested edits and teaching through each one. The same file lists the project's commands.

The project is managed with `uv`. Install the dependencies, generate the data, deploy the starter agent and try a prompt:

```bash
uv sync
uv run seed
uv run deploy starter
uv run stockpilot --agent starter "What's the stock for SKU-0042?"
```

`uv sync` reads `pyproject.toml`, and there is no requirements.txt. It installs the only four dependencies: `anthropic`, `rich`, `pyyaml` and `python-dotenv`. Add another package with `uv add <pkg>`. Should `uv sync` fail on package resolution, check whether a proxy is blocking PyPI.

`uv run seed` regenerates the data. `uv run deploy starter` deploys the agent to Claude Managed Agents and is idempotent, so repeating it is safe. The last line sends an ad-hoc prompt to the starter agent.

Three errors point to a skipped setup step. If you see `FileNotFoundError: data/products.csv`, run `uv run seed`. If you see `error: agent 'starter' not deployed`, run `uv run deploy starter` first. An `anthropic.AuthenticationError` means that `ANTHROPIC_API_KEY` has not been set in `.env`.